The head of an analyst pool wants a written standard for deciding whether a one-slide company profile is finished. The `/one-pager` command in the Investment Banking plugin of Anthropic's anthropics/financial-services repository carries an eight-item quality checklist to be met before delivery.

On content, all four quadrants must be populated with real data, no placeholder text may remain, and sources must be cited at the bottom. On formatting, the company's brand colors must be applied, accent bars must appear on all section headers, the financial table must be properly formatted, and there must be no text overflow or cutoff. The final item is an overall bar of investment banking quality, which the checklist describes as "GS/MS/JPM standard". The team head can hold each profile against the same eight items.